The `/init` command in Claude Code generates a starter CLAUDE.md, the file that gives Claude persistent project context. Anthropic's November 2025 guide shows the steps:

```
cd your-project
claude
/init
```

Claude then reads package files, existing documentation, configuration files and code structure. The file it produces typically includes build commands, test instructions, key directories and the coding conventions it detected.